**How to Get Started With AI at a Financial Institution: Rogo's Advice and Practice**

Anthropic asked Strib Walker, Head of Product at the finance AI platform Rogo, what he would tell a financial institution just getting started with AI. The first step below is his advice. The others describe Rogo's own practice and what Walker reported of its customers.

**Plan for operationalization.** Walker called operationalizing AI effectively a big part of getting started. Strong underlying intelligence is important, he said, but making it usable in real workflows takes time and effort. That means building processes, integrations, and validation layers around it.

**Put practitioners next to engineers.** At Rogo, former bankers, investors, and research analysts are embedded with the AI researchers and engineers, to close the gap between output that looks right and output that is right. The joint work covers model evaluation, prompting, artifact pipelines, and workflow design, and maps real desk work onto what frontier models like Claude can do.

**Test models on the actual work.** Rogo calls itself a model-agnostic business. It runs dedicated testing of each model across core financial workflows and dynamically routes tasks to the systems that perform best for a given job. Its tests look past raw financial intelligence to artifact creation, checking structure, clarity, and usability as well as correctness.

**Expect scoping to change.** Walker said the point was enabling new workflows and not only adding speed. Rogo's users can produce and revise full decks and financial models much earlier, and pursue several directions in parallel without the usual time constraints.

**Let users check the output.** Skepticism often turns to excitement when users see something usable emerge, Walker said, and the shift tends to stick once they validate the results.